About ten seconds after Claude answers a content capture test prompt on a Claude Desktop on third-party (3P) device, the stored logs can be searched for it. The test prompt here is `Run this command: echo laptop1-capture-check`. Open a terminal on the host where the OpenTelemetry Collector runs, and look through the log folder `/var/log/claude-otlp` for `prompt` or `tool_input` entries containing the marker, using `grep`:

```bash
grep -rohE '(prompt|tool_input)"[^}]*laptop1-capture-check' \
  /var/log/claude-otlp | sort -u
```